**In a multiagent session, whose point of view do "sent" and "received" describe?**

They describe the thread whose stream you are reading. In a Claude Managed Agents (beta) multiagent session, `agent.thread_message_sent` means the thread carrying the event sent a message to another thread. `agent.thread_message_received` means a message from some other thread arrived on it.

On the primary thread, read them from the side of the agent that the session runs. A `sent` event there shows that agent handing a task or a follow-up message to another agent. A `received` event there shows another agent delivering a report or a question to it. When you log these events, record which thread's stream each came from, since the direction depends on it.